`default` and `slack_default` are two of the six settings levels under `sources.guest_policy` and `sources.instructions` in the `anthropic_beta_claude_tag_slack_workspace` data source of the Anthropic Terraform provider. Neither has any nested attributes. The other four levels do carry identifiers: `slack_channel` and `slack_parent_channel` hold `slack_channel_id`, `slack_workspace` holds `slack_workspace_id`, and `slack_grid_channel` holds a `slack` block with `channel_id` and `workspace_id`.

```
sources.guest_policy.default         (no nested attributes)
sources.guest_policy.slack_default   (no nested attributes)
sources.instructions.default         (no nested attributes)
sources.instructions.slack_default   (no nested attributes)
```